A test-case generator for mobile teams runs two kinds of Claude calls: suites that a customer asks for, and nightly quality checks that the vendor runs for its own benefit. Charging customers for the second kind seems unfair.

With Linked billing, in beta on the Claude API, one customer's usage can be divided request by request. Requested suites set `bill_to` to `user_profile`, and Anthropic charges them to the customer's Claude organization at the customer's own rates, under the Linked Billing Beta Terms. Nightly checks stay with the vendor:

```json
{
  "billing_policy": { "bill_to": "self" }
}
```

Omitting `billing_policy` has the same effect, and only requests that send it need the beta header `user-profiles-billing-2026-10-01`. The split isn't available if Anthropic has limited the vendor's organization to billing customers, because the vendor then can't pay for requests itself.